An MCP server that asks a user for information through elicitation (an on-demand request for input) could have been given pre-filled values in several ways. Servers might have kept their own templates, the protocol might have gained a separate request type for forms with defaults, or defaults might have been made mandatory. All three options were turned down in favor of an optional `default` field on all primitive schema types. That decision was recorded in SEP-1034, a Model Context Protocol proposal dated 2025-07-22 with Final status. Protocol changes made after its finalization appear in the current specification, not in the SEP.